An application sometimes needs to find out in code what Claude Sonnet 5 supports and where its limits lie, for example when a tool displays details about the model that a user has selected. Those limits and capabilities are available programmatically. The interface to call for them is the Models API, which covers Claude Sonnet 5 (`claude-sonnet-5` on the Claude API).